**Verbatim quotes in review-reputation reports**

The review-reputation skill in Anthropic's Small Business plugin tells Claude to back each feedback theme with verbatim customer quotes, each tagged with where it came from, such as Gmail or Zoho Desk. Paraphrasing and summarizing are ruled out. Under a theme of slow shipping, its good example includes:

> "Package was 10 days late and support never responded." — [Zoho Desk]

The skill's reasoning is that the owner needs the customers' actual words, and that paraphrase destroys the report's credibility.